**Could someone show me a Claude `document` block with every option filled in? I keep seeing minimal versions and don't know what else is allowed, or which uploads it accepts.**

In the Messages API, the `document` block covers two kinds of Files API upload: PDFs (`application/pdf`) and plain text (`text/plain`). With the optional fields added, it looks like this:

```json
{
  "type": "document",
  "source": {
    "type": "file",
    "file_id": "file_011CNha8iCJcU1wXNR6q4V8w"
  },
  "title": "Document Title",
  "context": "Context about the document",
  "citations": { "enabled": true }
}
```

`source` points to the uploaded file by its `file_id`. The last three fields, `title`, `context` and `citations`, are all optional, which is why shorter examples leave them out. Setting `citations` to `{"enabled": true}` turns citations on.